**`navigate` results: acknowledgment first, `browser_state` when something changed**

`navigate` loads a page or moves through history in the browser use tool (`browser_toolset_20260801`) on the Claude API. On success, the executor in your application replies with a short text acknowledgment. If the tab's URL or title is different afterward, the executor also includes a `browser_state` block, the content block that reports browser details such as tab titles and URLs. Those titles and URLs come from the page, so treat them as untrusted input.